`GET /v1/organizations/spend_limits/effective` is an admin API endpoint on a Claude apps gateway that returns data in Anthropic's `SpendSummary` schema. A row covers one principal, meaning a developer who uses the gateway, for one period. It holds the resolved cap, the period-to-date spend, and an `actor` object. The gateway's version has some specifics: `user_id` holds the OpenID Connect (OIDC) `sub`, the stable user ID that your identity provider (IdP) assigns, and every row carries an extra `groups` array with the IdP groups last seen for that principal.